# Choosing an approach for latency-sensitive work on the Claude API

When response time matters, several Claude Platform options from October 2026 deserve a look. They differ in model, access requirements, and setup.

**Consider Claude Haiku 5.5 for large request volumes.** Released on October 7, 2026 under the ID `claude-haiku-5-5`, it is the most capable Anthropic model tuned for high-volume and latency-sensitive work. Its context window holds 1M tokens, its output can reach 128k tokens, and it supports adaptive thinking together with the effort parameter. Five platforms carry it: the Claude API, Claude in Amazon Bedrock, Claude Platform on AWS, Claude Models on Google Cloud (Google managed), and Claude in Microsoft Foundry.

**Consider fast mode if you want to stay on Claude Opus 5.5.** Research preview ended for this model on October 15, 2026. There is no access request, and the `fast-mode-2026-02-01` beta header is optional: requests work with it or without it. The Start, Build, and Scale usage tiers include a default fast mode rate limit for the model.

**Expect preview conditions on Claude Opus 5 and Claude Opus 4.8.** Fast mode on these two models has not left research preview. Every fast mode request to them still needs the `fast-mode-2026-02-01` header.

**Check support before turning off up-front thinking.** The setting is:

```json
{"thinking": {"type": "between_tools"}}
```

Acceptance is reported per model, so look it up. Since October 15, 2026, the Models API returns `capabilities.thinking.types.between_tools` from both `GET /v1/models` and `GET /v1/models/{model_id}`. Read that field for the model you picked, and send the setting only if the model accepts it.